An elevator servicing firm has a pipeline rule that rejects vendor software older than a stated floor. The engineer adding the Kubernetes package that connects Claude to the firm's work-order tools must type a number into that rule and has left it empty.

For MCP tunnels in Claude Enterprise, the number is 3.0.0. Anthropic supports the Helm chart `tunnel` at version 3.0.0 and later, so the rule should accept 3.0.0 and anything above it. The images of those releases are supported as well.

The floor can move, which makes a configurable value more practical than a hardcoded one. Anthropic gives notice before it raises the minimum. To compare an existing `helm` install against the floor, read its chart version:

```bash
helm list -n mcp-tunnel
```